`ant beta:sessions:events stream` is the subcommand of Anthropic's `ant` CLI that streams events from a Claude Managed Agents session (beta). It delivers only the events emitted after the stream opens and does not replay anything earlier. For that reason, a script has to start it before sending the kickoff message with `ant beta:sessions:events send`. This ordering is known as the stream-before-send pattern, and reversing it means the session's early events are missed.